**Local stdio MCP server (Claude Code)**

A local stdio MCP server is a Model Context Protocol server that runs as a process started by Claude Code. Claude Code launches it from the `command` and `args` fields of the server's configuration, where `command` specifies the executable. Despite the shared word, these fields have nothing to do with the commands you type at the Claude Code prompt, such as `/clear` or `/model`.